**Q: Is there a way to pull every API key in my Anthropic organization programmatically instead of looking them up one by one?**

Yes. The Claude API has a List API Keys endpoint, which sits in the beta organization part of the API reference. Send a `GET` request to `/v1/organizations/api_keys`; the full address is `https://api.anthropic.com/v1/organizations/api_keys`.

```bash
curl https://api.anthropic.com/v1/organizations/api_keys \
    -H 'anthropic-version: 2026-10-21' \
    -H "Authorization: Bearer $ANTHROPIC_API_KEY"
```

The result is paginated, so one call gives you a single page of your organization's keys and not necessarily all of them. A page holds 20 keys unless you change `limit`, and the `has_more` field tells you whether to fetch another page. Admin API keys appear only when you ask for them through the `key_types[]` filter.